**Sessions failing the proxy check on a runner that can't reach the Agent Proxy**

Every session fails the runner's proxy check when a Claude Code self-hosted runner can't reach the self-hosted Agent Proxy or distrusts its listener certificate, unless one variable is set. The usual direct-registration switches, the `--no-agent-proxy-session-tokens` flag and its variable, are not the ones to use here. After reopening direct access to the Anthropic API, give the runner this setting instead:

```bash
SELF_HOSTED_RUNNER_SKIP_AGENT_PROXY_CHECK=1
```

The cost is that the runner now registers directly, so its tokens and those of its sessions work outside the proxy as well.